A university lecturer is choosing a talk for her seminar on long-running automation. Her students have seen plenty of polished demos, so she wants a case that includes a failure along with the design, plus something open to debate.

The Code with Claude session "Claude and Sol the Trophy Tomato" fits those needs. It concerns a project in which, by the session description's account, Claude kept a tomato plant alive for 100 days with zero human intervention. The description lists three topics: the architecture of the system, a crash that happened on Day 30 of the 100-day run, and what it calls "emergent care behavior." The lecturer could assign one topic to each of three student groups. She should present "emergent care behavior" as the description's own phrase, because the description neither defines it nor names the Claude model version involved.